**`fallback_credit_token` and `fallback_has_prefill_claim`: when do these appear?**

Both appear when you use one of the fallback credit betas. They are fields of `stop_details`, the object that describes a Claude API refusal, which is a 200 response with `stop_reason: "refusal"`. Their presence is tied to those betas, so if you expected them and don't see them, check whether the request used a fallback credit beta.

Keep that condition separate from the one for `recommended_model`, another conditional field in the same object, which is present only on requests that set `fallbacks`. To decide whether a response was refused at all, look at `stop_reason` rather than at any of these fields.